Holding a customer's bucket tells a platform where that customer's Claude API requests go, but it doesn't make all content acceptable there. Protected health information is barred from that destination at all times. The destination in question is the workspace with Enterprise Frontier Safeguards (EFS) turned on, which is the route on Claude Platform for customers whose bucket is held by the platform offering EFS.